**Should I file a bug about the status after an error event?**

*Before I write to support: my stream delivered `session.error`, the agent clearly quit working, and the session status never changed from `running`. It's a Claude Managed Agents session with async tools. That looks like a contradiction to me.*

No bug report is needed for this. The agent and its scripts don't always end together. In a Managed Agents (beta) session with async tools, many errors stop the agent and leave its scripts open, and `running` is the expected status for as long as scripts are open. If you want those scripts to end, interrupt the agent.